The Slack × Claude Managed Agents example was moved from `anthropics/claude-cookbooks` to `anthropics/claude-quickstarts` because of the kind of project it is. The cookbooks README explains: "It is a runnable app rather than a notebook, and runnable apps belong in claude-quickstarts." The claude-cookbooks repository keeps the notebook demos, and `slack_data_bot.ipynb` is one of those that stayed. Claude Managed Agents, which both examples use, is Anthropic's hosted runtime for stateful, tool-using agents.